Someone who wants to chat with Claude in a terminal while Claude uses the tools of a Model Context Protocol (MCP) server can do so with a small command-line program. After launch, the program establishes a connection to the chosen server and prints the available tools; then a prompt accepts queries, and the output includes the tool calls that were made along with Claude's answer. That startup sequence of connecting, listing tools and chatting belongs to the MCP Kotlin tutorial client.